`"errored"` and `"expired"` results from Claude's Message Batches API lead to three different follow-up actions. An `"errored"` result whose API error type is `invalid_request_error` signals a validation problem, and the request has to be fixed before another attempt. An `"errored"` result with any other error type is handled as a server error, which is safe to retry. An `"expired"` result calls for resubmitting the request.